The `input` field of a streamed `tool_use` block is buffered by default on the Claude Messages API. The API holds each key and value until it is complete, and then emits it as multiple `content_block_delta` events containing chunked partial JSON. One consequence for requests with tools is timing: there might be delays between streaming events while the model is still generating a value.